Event deltas, the Claude Managed Agents feature for previewing response text while the model generates it, are in beta and use the beta header `managed-agents-2026-04-01`. Four platforms offer them, each with beta status: the Claude API, Amazon Bedrock, Claude Platform on AWS, and Claude Models on Google Cloud (Anthropic managed).